**Before Claude clicks "Place order" or "I agree"**

Buying something, changing an account, sending a message and accepting terms all have consequences or require affirmative consent, so a human should confirm them first. Consider a turn with three calls: click a field, type text, press Enter. The last of them could send a message, and approving only the first call would miss it. For that reason the confirmation check runs ahead of every call, inside the executor code your application supplies for the Claude API's browser use tool, `browser_toolset_20260801`.